**The error said something about libc, so I've spent all afternoon on libc and got nowhere. The message was "Claude Code native binary at ... exists but failed to launch". Is libc definitely the problem?**

Not necessarily. In the TypeScript Claude Agent SDK, `Claude Code native binary at <path> exists but failed to launch` comes with a libc suggestion appended, but that hint is just one possible cause.

The message itself means one of two things: the binary can't run, or the directory set in the `cwd` option doesn't exist. A missing `cwd` directory has nothing to do with libc, so confirm that directory exists first. Then check that the path points at the `claude` executable itself and that the file has execute permission.